Spellbook's consistency check runs the same contract review ten times in a row, with the same prompt and the same contract, and scores how consistently issues get flagged. The reasoning given in Anthropic's case study on the legal AI company is that a lawyer only trusts a review they don't have to repeat. Spellbook moved its review surface, the part of the product that reviews contracts, from Sonnet 4.6 to Opus 4.6 after customers said, in effect, that they had to run a review three or four times to find everything.